**Making your image identical to the one Claude processes**

Claude reports positions in the image it processes, so coordinates need no arithmetic when your copy already has those dimensions. Compute them for your model's resolution tier, scale the file, and upload it with no padding; Claude adds that, and the origin stays put. Then prompt for pixels: "Return the click point for the Submit button as `[x, y]` in pixel coordinates." This most dependable approach is called pre-resizing, and the Python helper `resized_size` supplies the dimensions.

```python
import math


def count_image_tokens(width: int, height: int) -> int:
    return math.ceil(width / 28) * math.ceil(height / 28)


def resized_size(
    width: int,
    height: int,
    max_edge: int = 1568,
    max_tokens: int = 1568,
) -> tuple[int, int]:
    def fits(w: int, h: int) -> bool:
        return (
            math.ceil(w / 28) * 28 <= max_edge
            and math.ceil(h / 28) * 28 <= max_edge
            and count_image_tokens(w, h) <= max_tokens
        )

    if fits(width, height):
        return (width, height)
    if height > width:
        resized_h, resized_w = resized_size(height, width, max_edge, max_tokens)
        return (resized_w, resized_h)

    aspect_ratio = width / height
    lo, hi = 1, width
    while lo + 1 < hi:
        mid = (lo + hi) // 2
        if fits(mid, max(round(mid / aspect_ratio), 1)):
            lo = mid
        else:
            hi = mid
    return (lo, max(round(lo / aspect_ratio), 1))
```